# Exercise: Count the Failures in This Event Log

A session in Claude Managed Agents (beta) has dynamic workflows enabled, meaning its agent can start runs that spread work across threads. Your client recorded the following, with `wrun_A` standing in for a real id:

```text
1. workflow_run.error         workflow_run_id=null    error.type=max_workflow_runs_error
2. workflow_run.error         workflow_run_id=wrun_A  error.type=timeout_error
3. workflow_run.status_ended  workflow_run_id=wrun_A  result.type=error  result.error.type=timeout_error
```

**Problems**

(a) How many separate things went wrong?
(b) Which line lets you remove `wrun_A` from your set of open runs?
(c) Will a `status_ended` event ever carry the error type from line 1?

**Solutions**

(a) Two. `workflow_run.error` reports either an error in a run or a start the server refused. Line 1 is a refusal: no run was created, so the id is `null`. Lines 2 and 3 describe one failure. A run that ends with `result.type: "error"` announces the error first on `workflow_run.error` and then repeats it on `workflow_run.status_ended`. The `error` object on line 2 has the same `type` and `message` fields as `result.error` on line 3.

(b) Line 3. Tracking continues past the error event until `status_ended` arrives, and no status event for that run comes after it. The other results it could have carried are `{"type": "completed"}` and `{"type": "stopped"}`.

(c) No. `max_workflow_runs_error` appears exclusively on `workflow_run.error`, with a `null` run id. It means the agent tried to start a run at the limit of open runs, which is 10 by default.